Before approving the project, the engineering director at a board game crowdfunding site asks for a short list of downsides. The developer has a working prompt that lets Claude sort backer complaints, and two candidate ways to hook it up to the help desk.

Each way of integrating Claude ticket routing has its own drawback. Push-based integration, where the support ticket system sends a webhook event to the routing service, requires exposing a public endpoint. Pull-based integration, where the code pulls the latest tickets on a schedule, might make unnecessary calls to the ticket system when the pull frequency is too high, or might be overly slow when the frequency is too low.

Next to each drawback the developer can list its benefit: push is more web-scalable, and pull is easier to implement. Both require wrapping the script in a service, so that work does not separate the options.